`CLAUDE_CODE_SESSION_ACCESS_TOKEN`, the signed JWT of a Claude Code session in a self-hosted environment (public beta on Team and Enterprise plans), is verified by a service in seven steps:

1. Check the `sk-ant-cc-` prefix and remove it.
2. Verify the signature against Anthropic's published keys.
3. Require `iss` to be exactly `ccr`.
4. Require `aud` to contain your environment ID.
5. Require `ccr:role` to be exactly `session_worker`.
6. Reject the token if `exp` is in the past.
7. Read the creator's identity from the `act` claim.